A change in a user's share status is reported for one user at a time in the Zoom Video SDK for Linux, whereas video and audio status callbacks pass a user list. Video status goes to `onUserVideoStatusChanged` with an `IZoomVideoSDKVideoHelper*` (video and camera controls). Audio status and active audio go to `onUserAudioStatusChanged` and `onUserActiveAudioChanged`, each with an `IZoomVideoSDKAudioHelper*` (audio controls). The Zoom plugin's Linux API reference in anthropics/knowledge-work-plugins places these on the callback interface `IZoomVideoSDKDelegate`, together with the share callback:

```cpp
virtual void onUserShareStatusChanged(IZoomVideoSDKShareHelper* pShareHelper,
                                     IZoomVideoSDKUser* pUser,
                                     IZoomVideoSDKShareAction* pShareAction) = 0;
```